**Q: I've been telling my team that plugin hooks and agents are Claude Code only. A colleague says she saw them work elsewhere. Who's right?**

Your colleague is. A Claude plugin's agents, the files matching `agents/*.md`, and its hooks, defined in `hooks/hooks.json`, load in Claude Code and also in Cowork tasks in the Claude desktop app.

Chat is where support is limited. In chat conversations on claude.ai, in the desktop app, or in the mobile apps, agents and hooks are normally ignored, meaning they are skipped while the plugin can still be installed. The one exception is a conversation with the unified Claude experience, where chat does not ignore them. Outside that case, don't rely on a plugin's agents or hooks in chat.